**I have a document stored with the Files API and want the model to attach it to a web form through the browser toolset (Anthropic Python SDK). How do I permit that one document?**

List its ID in `upload_document_ids` on `BetaLocalFilePolicy`, the file policy that the SDK ships for `browser_toolset_20260801`. The parameter takes a list of Files API document IDs that the model may attach in an upload.

```py
from anthropic.tools.browser import BetaLocalFilePolicy

file_policy = BetaLocalFilePolicy(
    upload_roots=["/task/uploads"],
    upload_document_ids=["file_011CNha8iCJcU1wXNR6q4V8w"],
    download_dir="/task/downloads",
)
```

Pass the policy to your driver as `file_policy`. The other upload requirements still apply: turn the member on with `configs={"file_upload": {"enabled": True}}`, supply a `confirm` callback, and implement `file_upload` in your driver class.